The Claude Fable 5.2 launch offers give extra Fable usage to subscribers on eligible paid Claude plans. They run only for a limited time after the launch of Fable 5.2. On the Pro plan and standard Team seats they are an exception to the normal rule, under which Fable 5.2 and Fable 5.1 are not included in the plan's usage limits.